**`TLS certificate reloaded` in the `mcp-proxy` log**

`TLS certificate reloaded` is the line in the `mcp-proxy` log that confirms a Claude Enterprise MCP tunnel's proxy loaded your renewed server certificate. It appears within 2 minutes of writing the new files, and you look for it on each install. One case is handled differently. On Helm, if the pods are in `Init`, delete them so that they restart, and skip the log check.